# Troubleshooting unexpected control results in the security posture response

These entries cover the `controls` list returned by the Compliance API endpoint `GET /v1/compliance/organizations/{organization_id}/security_posture`.

**The status is `failed`, yet the value looks right.** The usual meaning is that the current value falls short of the recommended value. There is a second cause: an attestation that the endpoint does not return can give a control the `failed` status too. A null `attestation` does not rule this out, because that field is also null when the stored attestation is of a kind the endpoint omits.

**The status is `not_evaluated` and `current_value` is null.** A read did not succeed. Either the control's own setting could not be read, or the unreadable one was a different setting that determines whether the control applies.

**`setting_name` is null.** This is a valid result. The field carries the `name` of the effective-settings entry that the control reads, and a control that reads no entry of that kind has nothing to name.

**A control shows neither a pass nor a failure.** Check for `descriptive`, which marks a control reported for information only, or `not_applicable`, which marks one that does not apply to the organization.

**Nobody can attest to a manual control.** A manual control is one that only a person can check. If its status is `attestation_not_enabled`, no one in the organization can attest to it. The status `not_attested` describes a different case, in which attesting is possible but no attestation is in effect.